**New here. My coding agent got `stop_reason: "refusal"` mid-thread. Is there a call that deletes just that turn so I can carry on?**

A continue request can't do that. On a Claude API message thread (beta, header `message-threads-2026-08-12`), the server might already be holding the refused turn, so don't continue from that response. Start over from your own copy of the conversation with `"thread": {"type": "create"}`, either omitting the turn that led to the refusal or rewording it. One exception applies: check whether the refused response contains a `compaction` block. If it does, what was refused is the conversation summary, the API stored nothing, and this procedure doesn't apply.